The install name decides how you adapt the commands for removing one install of a Claude Enterprise MCP tunnel. Helm commands are written for the name `mcp-tunnel` and use `values.yaml`. An install with another name substitutes it for `mcp-tunnel` in each step and command, including those in linked procedures. Docker Compose commands run in the install's deployment directory. Argo CD and `kubectl apply` (Kustomize included) follow the Helm instructions wherever no tool-specific ones exist. These rules hold unless a step says otherwise.